**Is there an Anthropic course on testing models and prompts, and how is it laid out?**

Yes. Claude Academy, at academy.claude.com, has a course called "Introduction to evals". An eval is an evaluation, which is the term to look for when you browse the Academy's courses.

The course is split into three parts, in this order:

1. "Before launch"
2. "After launch"
3. "Quiz and next steps"

The first two parts hold the lessons, divided by whether the work comes before or after you launch. The third part holds the course quiz and the completion badge.